Length affects whether AI-generated text can be identified by its mark. When a passage is very short, there is not enough text to yield a reliable signal, and detection may come back empty. This is one of the stated limitations of the watermark that supported Claude models embed imperceptibly in their text output. Anyone checking a brief snippet for a Claude watermark should not read its absence as evidence that no AI produced or processed the snippet.